Marta, an IT lead at a furniture maker, wants a test organization next to a production one for Claude Desktop. She plans to give each a different owner and still have both use the company email domain for login.

That plan fails with the Enterprise Admin Console, the Anthropic-hosted console for configuring Claude Desktop 3P, where the app sends model requests to the company's own inference provider. When no existing organization has verified the Primary Owner's email domain, a new organization begins with its own sign-in settings. Two organizations with separate sign-in settings can't verify the same domain.

To share single sign-on and verified domains, Marta names the same Primary Owner for both organizations when she asks her Anthropic representative for them. She verifies that person's email domain in the first organization before requesting the second.